**`onFailure: "block"` for Claude Code hooks**

`onFailure: "block"` is a setting for command hooks and HTTP hooks that Claude Code added in version 2.1.295 (October 8, 2026). It decides what happens when the hook itself fails. With it set, the action that the hook covers is blocked in three cases: the hook can't start, the hook times out, or the hook exits with an unexpected code. Without it, such a failure lets the action through.

```
onFailure: "block"
```